**Glossary: the filesystem side of a self-hosted sandbox**

These terms apply to Claude Managed Agents environments created with `config.type: "self_hosted"`, where tools execute on your infrastructure and an SDK worker serves them.

**Working directory (`workdir`).** The base directory for tool calls. The file tools can reach it without further configuration.

**File tools.** The five tools `read`, `write`, `edit`, `glob` and `grep`. They are the only tools that the path rules of `AgentToolContext` govern.

**`allowed_roots`.** A list of additional directories that the file tools may reach beyond the working directory. It is also spelled `allowedRoots` and `AllowedRoots`.

**`read_only_roots`.** A list of directories under which `write` and `edit` refuse to act. Its other spellings are `readOnlyRoots` and `ReadOnlyRoots`.

**`bash`.** A built-in tool that stands outside both lists. A shell command can touch a path that `read` or `write` would reject, because the guardrail covers the file tools only.

**Memory store directory.** The place where an attached memory store appears, `/mnt/memory/<store-name>/`. `EnvironmentWorker`, the SDK class that polls for work and executes tools, enters these directories into the two lists on its own, so you add nothing by hand. The host must be Linux or macOS with `/mnt/memory` writable. Windows does not qualify, since memory files are opened with `O_NOFOLLOW`.

**Skills directory.** `{workdir}/skills/<name>/`, filled with the agent's skills before the first tool call. `AgentToolContext` does the download once it has both `client` and `session_id`. The SDK and the `ant` CLI mark the downloaded files executable; code that fetches skills by itself must set those permissions.